**Q: My parser expects numbers for the money fields in `spend_summary`. What's actually in that object when listing spend limit increase requests on the Claude API?**

Expect strings for those fields. In the example response for `GET /v1/organizations/spend_limit_increase_requests`, `amount` and `period_to_date_spend` are quoted values. The `spend_summary` object there has nine fields: `actor`, `amount`, `auto_raise`, `currency`, `period`, `period_to_date_spend`, `scope`, `source` and `spend_limit_id`. The non-object ones look like this:

```json
{
  "amount": "50000",
  "currency": "USD",
  "period": "daily",
  "period_to_date_spend": "12050.5",
  "spend_limit_id": "spend_limit_id"
}
```

The sample `"12050.5"` includes a decimal point, so an integer-only conversion would not handle it. The other four fields, `actor`, `auto_raise`, `scope` and `source`, are nested objects.